The skill-creator skill in anthropics/claude-plugins-official notes that a user might want an existing skill updated instead of a new one created. In that case, whether on Claude.ai or in Cowork, Claude is to preserve the original name. It notes the skill's directory name and the `name` field in the frontmatter and uses both unchanged. In the example given, an installed skill called `research-helper` is output as `research-helper.skill`, not `research-helper-v2`.